**`CLAUDE_ENVIRONMENT_ID is required`**

`CLAUDE_ENVIRONMENT_ID is required` is an error from the Claude Managed Agents TypeScript MCP server in anthropics/claude-quickstarts (`managed-agents/mcp-server-typescript`). Under Claude Desktop, it means that the env block is missing from the Desktop config, since stdio servers don't read the shell's environment. The block carries the API key and the ID of the environment that sessions are created with:

```json
"env": {
  "ANTHROPIC_API_KEY": "<your key>",
  "CLAUDE_ENVIRONMENT_ID": "<from step 1>"
}
```

The placeholder refers to the ID returned by `ant beta:environments create` during setup. With Claude Code, the thing to check is the `--env-file` path.